# Loud and quiet differences in Claude Enterprise analytics requests

When a Claude Enterprise integration leaves the legacy reports (`usage_report`, `cost_report`, `user_usage_report`, `user_cost_report`) for the beta Usage and Cost Analytics API (`/analytics/usage` and `/analytics/cost`), some differences are rules that the request must satisfy. Others let the request succeed and change the data that comes back.

## Rules on the request

- `exclude_deleted_users` needs `group_by[]=actor` beside it. Sent without that grouping, it produces a 400 error.
- Setting `time_bucket_width`, the size of each time bucket, makes `ending_at` mandatory. On `usage_report` and `cost_report`, `ending_at` could be left out alongside `bucket_width`.
- One request with `1m` buckets may cover 24 hours at most. Those two legacy reports allowed up to 31 days of them.

## Changes that raise no error

- **A mistyped model name.** The legacy reports answered an unrecognized `models[]` name with a 400 error. The newer API treats such a name as matching nothing, so a typo looks like an unused model.
- **The Claude Tag product value.** Responses now carry `product: "claude_tag"` where the legacy reports had `product: "claude-tag"`. The `products[]` filter takes both spellings, so the request works while a comparison against the hyphenated string never matches.
- **Extra actors.** An actor is the identity behind a request. Grouping by `actor` alone returns users, non-user identities and an `actor: null` row for unattributed usage. The match for `user_usage_report` and `user_cost_report` is `group_by[]=actor&actor_types[]=user_actor`.
- **A narrow deletion filter.** `exclude_deleted_users` removes only rows whose `actor` is a user with `deleted: true`. It leaves the `actor: null` rows and other identities in place.